**We've been moving internal services to IPv6. Can the MCP tunnel proxy on Claude Platform reach an upstream MCP server over IPv6? I saw an egress range in the tunnel network requirements and figured that governs it.**

IPv6 won't work for that connection. In MCP tunnels (research preview), the link from the proxy to the upstream MCP server supports IPv4 only, so the server needs an IPv4 address the proxy can dial.

The egress range you found describes another hop, the one from cloudflared to the tunnel edge. It doesn't determine how the proxy reaches your server. For the proxy-to-upstream hop, the default allowed addresses are the RFC1918 private ranges `10.0.0.0/8`, `172.16.0.0/12`, and `192.168.0.0/16`.